The published timestamp is the recommended basis for comparison when an MCP Registry aggregator, a service that collects the registry's server listings, faces two versions of an MCP server and neither is a valid semantic version. In that case the aggregator SHOULD order the pair by when each was published. Non-semantic strings such as `2025-06-18` and `2025.06.18` are allowed by the registry, so this case can arise. The rule that a version marked "latest" is later is listed before it. The MCP Registry is in preview, with breaking changes or data resets possible.